Say the Activity Feed served an Access Transparency event whose `transparency_log_leaf_index` is 41, and you want proof from the shell that the beta transparency log contains it. With the key you use for the Activity Feed stored in `ANTHROPIC_COMPLIANCE_ACCESS_KEY`, one curl GET request carrying that index reaches the Compliance API's inclusion endpoint:

```bash
curl --fail-with-body -sS -G "https://api.anthropic.com/v1/compliance/transparency_log/inclusion" \
  --data-urlencode "leaf_index=41" \
  -H "x-api-key: $ANTHROPIC_COMPLIANCE_ACCESS_KEY" \
  -H "anthropic-version: 2026-10-21"
```